A weather-briefing service for sailing clubs follows its agent from Go and leaves the loop only when the session goes idle with its turn complete. A colleague reviewing the code asks what happens if the session ends altogether instead. Nothing in the switch covers that.

Claude Managed Agents has a distinct status event for it. In the Anthropic Go SDK it is `anthropic.BetaManagedAgentsSessionStatusTerminatedEvent`, and receiving it is a signal to exit the event loop with no further condition. That differs from the idle event, where the stop reason must be checked first.

```go
// stream comes from client.Beta.Sessions.Events.StreamEvents
events:
for stream.Next() {
    switch event := stream.Current().AsAny().(type) {
    case anthropic.BetaManagedAgentsSessionStatusIdleEvent:
        if event.StopReason.Type != "requires_action" {
            break events
        }
    case anthropic.BetaManagedAgentsSessionStatusTerminatedEvent:
        break events
    }
}
if err := stream.Err(); err != nil {
    panic(err)
}
```